A manufacturer's admin console has a "remove plugin" action. Its developer planned follow-up jobs to clear access rules, revoke sharing and poll until the plugin vanishes from listings.

With the Claude Enterprise Plugins API, those jobs are unnecessary. When `DELETE /v1/organizations/plugins/{plugin_id}` returns, the plugin, its versions and their files are gone from every read, and members are no longer served it.

Related access records go too, depending on ownership. For an organization-owned plugin, the installation settings (which control who can use it) are removed with it. For a member-owned plugin, its shares (the record of who the member shared it with) are withdrawn, and the plugin disappears for its owner as well. The console's confirmation dialog should say that the owner loses it and that deletion cannot be undone. The call works on plugins in a `manual` marketplace.